A `model` object sent in a Claude Managed Agents (beta) agent update overwrites the stored object whole, and keys missing from it aren't kept. Leaving out `inference_geo`, for example, clears the agent's inference geo pin. A single key is exempt, `effort`. With an unchanged model `id`, an omitted `effort` leaves the stored level alone; with a different `id`, it resets to the new model's default. On an agent stored with `claude-opus-5-6`, this Python update removes any geo pin yet keeps the effort level:

```python
client.beta.agents.update(agent.id, model={"id": "claude-opus-5-6"})
```